A skill in the Claude for Manufacturing plugin cannot take for granted that it may post a message or save a file back into Microsoft 365. Reading is the default there, and writing becomes possible only if an admin opts in. Teams is stricter still, having no write path at all. These limits come from the plugin's binding rule, which is set down in the file `artifact-style.md`.